Spans from a Messages API request and spans from a Claude Managed Agents session differ in data handling, although OpenTelemetry API tracing exports both. The feature behind a span sets its status. Tracing on `/v1/messages` is eligible, subject to the restrictions on Covered Models, while Managed Agents is not. The status in question is eligibility for zero data retention, abbreviated ZDR.